A gateway that only handles 200K of context needs attention after the September 29, 2026 release of Claude Code, version 2.1.285. From then on, Opus 4.7+, Sonnet 5+ and Fable used their 1M context window even when requests went through a custom endpoint, so users of a 200K-limited gateway should run `/autocompact 200k`. The sessions affected are those behind a custom `ANTHROPIC_BASE_URL`.